Juno's two founders, who build an AI health assistant for chronic illness, lean on Claude Code and Claude Cowork to move fast. According to the Juno case study, Cowork can take a task like building a pitch deck most of the way to done on its own. For heavier work, the team kicks off large batches of agents, sometimes around 100 at once, to work a complex build in parallel. "Being a team of two, you have to be extremely efficient," CEO Marshall Gould said.